A hotel group's developer is building an admin screen with a dropdown of the categories used to classify Claude Enterprise spend. The group has more than 20 active categories, yet his first call brings back only 20.

These categories are tag keys from project tags, a beta Claude Enterprise feature. The Admin API's List Project Tag Keys request returns active tag keys, newest first, and one response holds up to 20 unless more are requested. The response has a `data` array and a `next_page` field:

```json
{
  "data": [
    {
      "type": "project_tag_key",
      "id": "tkey_011CApj74oBi3YEPAowfXi4W",
      "key": "cost_code",
      "allow_any_value": false,
      "created_at": "2026-11-06T18:02:00Z",
      "archived_at": null
    }
  ],
  "next_page": null
}
```

Every object carries `type`, `id`, `key`, `allow_any_value`, `created_at` and `archived_at`. His dropdown can show `key`, the category's name.